# One Check Function, Three Delivery Modes: Server SDKs for MCP Events

The MCP Events Extension (SEP-3415, created 2026-10-05, status Final) lets a client subscribe to things that happen in an upstream system. Events reach the client in one of three modes: poll (`events/poll`), push (`events/stream`) or webhook (`events/subscribe`). The SEP's non-normative server SDK guidance sets the goal that implementing an event should take no more effort than implementing a tool.

The central piece is the *check function*. The author writes one function that looks for changes since a cursor, the opaque position marker that the server defines. That function backs every delivery mode, and the SDK handles the mechanics of delivery according to what the client asked for.

Delivery modes are inferred by default and are not declared by the author. The SDK builds the `delivery` array of each `events/list` response from these rules:

| Mode | Available when |
| - | - |
| Poll | The SDK SHOULD enable it by default, so it is there unless the author opts out |
| Push | The transport supports streaming (Streamable HTTP or stdio) |
| Webhook | The server has `webhook_ttl` configured |

Any mode that the author has explicitly disabled is then removed from the array.

Poll is the simplest case. An `events/poll` request arrives, the SDK calls the check function, and the result is returned. The server stays stateless.

Some upstreams are push-only: events arrive by webhook, WebSocket or message bus, and no cursor-addressable change feed exists. There is no meaningful check function to write for them, so the author declares the event with `emit_only=True` and leaves the function out. Poll for such an event type is backed by the SDK's ring buffer, which is filled by the events that the server emits.